Priya leads conversion work for an online furniture shop. She spends her mornings in Claude drafting plans, and she wants to look at how her website tests are doing, and how visitors behave, without switching to another window each time.

The Wingify plugin, listed in the Claude marketplace, addresses this kind of need. Wingify helps teams do three things directly from Claude: analyze experimentation performance, review behavior insights, and manage testing campaigns. The listing pitches the plugin as a way to optimize digital experiences from Claude and to "supercharge your CRO workflow", which is the listing's own promotional wording.

To get started, Priya opens the Wingify page in the Claude marketplace at https://claude.com/marketplace/plugins/wingify and selects "Add to Claude", which opens in a new tab.